Timing matters when a refused Claude request is queued for another attempt: the cheaper retry must go out within 5 minutes. It also has to be the same request, addressed to a permitted fallback model. What earns the lower price is a token that the refusal places in `stop_details.fallback_credit_token`. Copy that value into the retry's `fallback_credit_token` parameter, with the `fallback-credit-2026-07-01` beta on both calls, and you have redeemed fallback credit on the Messages API.